Which company acts as data processor is one point that separates the two paths for building with Claude on Google Cloud. Where that role belongs to Google, the path is named Claude Models on Google Cloud (Google managed). Where it belongs to Anthropic, which also operates the service, the path is named Claude Models on Google Cloud (Anthropic managed). Anthropic described both in an article dated October 22, 2026.